Besides the hosts for model calls and for the database, a firewall log for a self-hosted Claude Managed Agents server may show a host that issues credentials or one that lists models. The first appears when the server's credential for model calls comes from a service. The second appears when the inference provider, the service answering model calls, lists its models on a separate cloud provider service. All four belong to the server's defined list of destinations, and the server connects to nothing beyond the entries on that list.